# Migration cheat sheet: cost breakdowns without `description`

A Claude Console organization that grouped the legacy `/v1/organizations/cost_report` by `description` needs a new approach on the beta Usage and Cost Analytics API, which has no such field. Structured dimensions replace it, and all seven fit together, as in this Python SDK request:

```python
import anthropic

client = anthropic.Anthropic()

rows = client.beta.organization.analytics.cost.list(
    starting_at="2026-09-01T00:00:00Z",
    ending_at="2026-09-08T00:00:00Z",
    time_bucket_width="1d",
    group_by=["model", "cost_type", "token_type", "context_window",
              "service_tier", "inference_geo", "speed"],
    limit=1000,
)
```

`time_bucket_width="1d"` is what keeps these rows daily. Drop it and each row covers the full week, because this successor to `bucket_width` (default `1d`) has no default. The cost endpoint accepts `1h` and `1m` as well, along with every filter.

**Parameters to rename**

| Legacy | Analytics API |
| --- | --- |
| `account_ids[]`, `service_account_ids[]` | `actor_ids[]`, same tagged IDs |
| `group_by[]=account_id` | `group_by[]=actor` or `actor_type`; read `actor.user_id` |
| `group_by[]=service_account_id` | `group_by[]=actor` or `actor_type`; read `actor.service_account_id` |
| `context_window[]` | `context_windows[]` |

**Values to expect**

| Case | Legacy | Analytics API |
| --- | --- | --- |
| Default workspace | `workspace_id: null` | Its real `workspace_id` |
| Usage with no geo | `"not_available"` | `null` |
| Usage with no tier | `"standard"` | `null` |
| Cost `service_tier` | `standard` or `batch` | The actual tier |
| `amount` format | `"123.45"` | `"123.450000"`, with `list_amount` added |

One legacy label lives on as a filter value: `inference_geos[]=not_available` continues to match rows that have no inference geo, even though those rows display `null`. The default-workspace line doesn't hold for Claude Enterprise organizations, where `workspace_id` is `null`.